A name that shows up greyed out under "Add people", while delegating smart reports access in Claude Enterprise, can't be picked yet. The label beside it reads "Not on Custom roles". The fix has three parts: change that member's access level in Organization settings > Members, close the Manage access screen and open it again, and add the person. Delegates must be on the Custom roles access level.